Someone who has never worked with Python threads can still learn to summarize long Claude conversations in the background, since threading experience helps but is optional. What that person does need is a basic grasp of using the Claude API and formatting messages, along with an Anthropic API key, the Anthropic SDK and a Python version no older than 3.11. Those are the entry requirements for "Session memory compaction," the Claude Cookbook recipe published in January 2026.